Spotting a mistake in a request you already sent to Claude in Slack leaves two options, and the dependable one is posting the fix as a fresh reply in the thread. Editing the original message isn't invisible, since every edit delivers a before-and-after note to Claude, but no task ever begins from an edit alone. Claude Tag, the product that runs Claude in a Slack workspace, treats edited messages this way.